**Q: I have a pile of unstructured text and want to turn it into a knowledge graph with Claude. Does Anthropic have a worked example, and what's in it?**

Yes. Anthropic's claude-cookbooks repository on GitHub has a guide titled "Knowledge Graph Construction with Claude" in `capabilities/knowledge_graph`. It teaches how to build knowledge graphs from unstructured text and covers four classical construction tasks: named entity recognition, relation extraction, entity resolution and entity summarization.

The folder has three parts. The main tutorial is the notebook `guide.ipynb`. The `data/` directory holds gold-standard triples for evaluation, and `evaluation/` holds the precision/recall scoring scripts. Instructions for running the evaluation are in `evaluation/README.md`.